**What should I title an internal dashboard built from this call? I was going with "Everything this Bundle can reach on GitHub."**

```python
client = anthropic.Anthropic()

result = client.beta.organization.claude_tag.bundles.repositories.retrieve(
    "capp_011CZkZjLP1cWxj5EtMmdgbq"
)
```

That title overstates the data. This Python SDK call to the Claude Tag API (beta, Claude Enterprise organizations only) returns two lists for one Claude Tag Bundle, which gives Claude GitHub access wherever it's attached in Slack: the write access list in `repositories` and the read-only list in `read_only_repositories`.

Together they aren't a full audit. Some access appears in neither list, such as access to a personal account's repositories. "Listed repositories" describes the result accurately. Note also that an `owner/*` entry like `acme-labs/*` is one line that covers every repository Claude's GitHub App reaches in that GitHub organization, including ones that it reaches later.